**Where does the token go when a Claude Managed Agents agent uses an MCP server that needs auth? I expected to set it next to the server URL in Java.**

It goes in a vault, which is a separate object holding credentials for MCP server URLs. The server declaration on the agent (`BetaManagedAgentsUrlMcpServerParams`, with its `name` and `url`) carries no authentication. The connection between the two is made by the session, which attaches one or more vaults containing credentials for those URLs.

In the Anthropic Java SDK, call `.addVaultId(...)` when creating the session:

```java
var session = client.beta().sessions().create(SessionCreateParams.builder()
    .agent(agent.id())
    .environmentId(environment.id())
    .asyncTools(BetaManagedAgentsSessionAsyncToolsEnabledParams.builder().build())
    .addVaultId(vault.id())
    .build());
```

`vault` comes from the beta call `client.beta().vaults().create(...)`, and credentials are added to it with `client.beta().vaults().credentials().create(...)`.